What `claude_plugin_archive_accessed` records is narrow: the download of an archive belonging to a member-owned plugin in a Claude Enterprise organization. It is emitted on the Compliance API Activity Feed, and it stands alone among reads, because no other read through the Plugins API is recorded there. The event also carries a caveat. A record is not guaranteed, so a download may have happened even when the feed shows none.